**I have a working cURL request and a Python script for a Claude Managed Agents feature. Can I translate the names across to TypeScript by analogy and save myself a lookup?**

No. Class names, method names, namespaces, fields and behavior in the TypeScript SDK should not be extrapolated from cURL request shapes or from another language's SDK. Your two examples don't establish what the TypeScript binding is called.

Look the binding up in the TypeScript SDK repository (the SDK that npm publishes as `@anthropic-ai/sdk`) or on the relevant docs page. The common starting calls are `client.beta.environments.create`, `client.beta.agents.create` and `client.beta.sessions.create`. For anything whose TypeScript form you haven't seen written out, check one of those two places before you write the code.